"Claude in Microsoft Foundry: Building agents for production" is a webinar that claude.com offers on demand. Its intended audience is developers and architects who have finished the experimentation stage and want to take an agent powered by Claude into production on Azure. The session concentrates on building for production, and its featured speakers are Caroline Matthews, Applied AI at Anthropic, and Keiji Kanazawa, Principal PM at Microsoft.